# True or false: links and turn spans under async tools

Four statements test what changes when a Claude Managed Agents session has async tools. Claude Managed Agents is in beta and uses the header `managed-agents-2026-04-01`. Web fetch and OpenTelemetry spans both remain supported in these sessions, each with rules of its own. A span is OpenTelemetry's timed record of an operation.

**1. Once a custom tool returns a URL, web fetch always treats it as a URL that appeared in the session.**

False. A link in a custom tool's result might not qualify. If a ticket-search tool returns the address of a status page, the agent's plan can't assume that the address counts.

**2. The developer can hand such a URL to the agent in a `user.message`.**

True, and the order matters. Verify first that the URL is one that you expect, then put it in the `user.message`. This procedure is for cases where the agent must fetch the URL.

**3. One turn always produces exactly one turn span.**

False. A turn span corresponds to one period in which the status is `running`, which can be less than the whole turn. A turn that goes idle at `requires_action` therefore has more than one turn span. Counting turn spans overstates the number of turns whenever that happens.

**4. All calls that the API runs in one turn share the same parent span.**

False when the turn has several turn spans. The span of a call that the API runs is nested under the turn span in which that call runs. One call that runs before the idle period at `requires_action` and another that runs after it have different parents, even though they belong to the same turn.